The git setup step in the support-desk runbook of anthropics/single-agent-loop-kit turns the example folder into a repository and commits its starting state:

```bash
git init && git add -A && git commit -m "Starting point"
```

With that in place, the fold of a subagent that Claude Code carries out later can happen on a branch the user is free to throw away. The step is skipped when the kit is already a git checkout.